Anyone can send a meeting invite, and a calendar assistant's event lookup tool returns whatever links the sender put in the description. The developer wants Claude to open pages that the user pastes and leave those invite links alone. His current workaround strips links with a regular expression.

Claude's web fetch tool can fetch URLs that appeared earlier in user messages, in client-side tool results (output from tools that the app runs itself), or in web search and web fetch results. The `url_sources` parameter removes the client-side category:

```json
{
  "type": "web_fetch_20250910",
  "name": "web_fetch",
  "url_sources": {"client_tool_results": {"type": "none"}}
}
```

With this definition in the Messages API request, a URL that appears only in the lookup tool's output is not fetched. The setting is one mitigation for data exfiltration. Web fetch should still be used only in trusted environments or with non-sensitive data.